# Worked example: one escalated transaction, from kickoff to audit trail

This trace follows `txn-review-struct`, a $4,950 cash deposit, through the Claude Cookbook's fraud-review agent, which runs on Claude Managed Agents with MongoDB Atlas and the Python SDK.

The application first opens the session's event stream and, within that block, sends the list of flagged IDs (`PENDING`) as a `user.message` event:

```python
kickoff = {
    "type": "user.message",
    "content": [
        {"type": "text", "text": "Review these flagged transactions: " + ", ".join(PENDING)}
    ],
}
with client.beta.sessions.events.stream(session_id=session.id) as stream:
    client.beta.sessions.events.send(session_id=session.id, events=[kickoff])
    for ev in stream:
        ...  # service tool calls
```

The system prompt requires the agent to call the custom tool `escalate` for structuring amounts of $4,900 to $4,999, and this deposit is in that range. The call brings the session to its `requires_action` pause. No data handler serves `escalate`; the loop passes its input to a resolver function that asks a person. In the cookbook's interactive run the recommendation was reject and the reviewer typed reject, so the agent received `{"human_decision": "reject"}` as the tool result. The system prompt tells it to call `record_decision` next with that verdict, `escalated=true` and its original `recommended_decision`.

Afterward, the application looks in `audit_events` for entries whose `event_type` is `"escalated_to_human"` and compares `event_data["human_decision"]` with `event_data["recommended_decision"]`. A mismatch counts as a human override. That run logged three escalations, the reviewer concurred on each, and the override count was 0. With the `AUTO_APPROVE` flag set, the same comparison yields 1, from a seeded override on this transaction.